**Q: I read that Claude got quicker at saving things to SharePoint and OneDrive. What actually changed to make it faster?**

The change is in who provides the file's contents during a save. Anthropic's Claude changelog, in an entry titled "Claude now saves files to SharePoint and OneDrive faster," explains that the Claude app can now supply the contents of the file when Claude saves to either service. Claude no longer has to write all of that content out itself as part of the save, and skipping that step is why saves finish sooner. The improvement is generally available for eligible organizations on Claude's Team and Enterprise plans.